**An MCP server's tools keep coming back as unavailable in Claude Code**

One `No such tool available` error needs no response, but a run of them on the tools of a single MCP server is a reason to look at that server. Start with its status. From a shell, the command is `claude mcp list`, and at the prompt of the running Claude Code session it is `/mcp`. The `/mcp` command is also where a failed server gets reconnected.